**My understanding is that the earnings-analysis skill keeps the charts out of the Word report and hands them over only as image files. Is that right?**

No. The earnings-analysis skill in Anthropic's anthropics/financial-services repository instructs Claude to embed all 8-12 charts throughout the DOCX earnings update report itself. The PNG/JPG chart files are also handed over at delivery, but only for reference. Besides the charts, the report-creation step calls for 1-3 summary tables and a complete sources section in which the references are clickable hyperlinks. The finished Word document therefore holds the charts, the tables and the linked sources together.